**Lab Exercise: Shaping an Agent List With `ant`**

Try each task with the Claude API's `ant` CLI before reading its answer. All tasks use agents, a beta resource reached through `ant beta:agents`.

**Task 1.** Show the first two agents as complete records.

```bash
ant beta:agents list --format jsonl | head -n 2
```

*Why it works:* `jsonl` writes one item per line of JSON, so line-based tools such as `head` and `grep` return whole items. List endpoints auto-paginate, so no paging loop is needed.

**Task 2.** Keep only the ID, name and model of each agent.

```bash
ant beta:agents list --transform "{id,name,model}" --format jsonl
```

*Why it works:* `--transform` accepts a GJSON path that filters or reshapes the response. On a list it runs against every item individually, which is why the path names item fields directly and skips the pagination envelope around them. `--format raw` is the exception, because it applies the path to the envelope.

**Task 3.** Produce output for a YAML parser.

```bash
ant beta:agents list --format yaml
```

*Why it works:* the items are gathered into one YAML list. A stream's events are treated the same way.

**Task 4.** Starting from Task 3, print bare agent names, one per line.

```bash
ant beta:agents list --transform name --format yaml --raw-output
```

*Why it works:* `--raw-output` (short form `-r`) removes the quotes from string results, like `jq -r`. Combined with `--format yaml`, it makes the selected strings print as plain lines in place of a YAML list.